**Q: Is there a request-level switch for getting citations from a PDF I uploaded through the Claude Files API? And can I label the document with a readable name?**

Both settings go on the `document` content block that references the file. Next to `source`, add `title` for the readable name and `citations: { enabled: true }` to turn on citations for that document. In the TypeScript SDK (0.119.0 or later, no beta header), where `uploaded` is the result of `client.files.upload`:

```typescript
{
  type: "document",
  source: { type: "file", file_id: uploaded.id },
  title: "Q4 Report",
  citations: { enabled: true },
}
```

Put this block in the user message's `content` array of `client.messages.create`, alongside the text block with your prompt. Note that `title` and `citations` sit beside `source`, not inside it.